**When the first review runs out of budget**

Suppose the trial run of the Claude Cookbook's `scheduled_review.py` (Python Claude Agent SDK) ends with exit code 1 and `error_max_budget_usd`. Scheduling it in that state only repeats the failure every cycle. The reason is that the first review runs cold, with no earlier session, and it has to finish to leave a baseline that later runs can resume. Without a baseline, every cron invocation hits the identical error. Fix it before adding the crontab entry by increasing the cap on the baseline review, `FIRST_RUN_BUDGET_USD`.